**Which `version` wins when two plugin files set one**

Two files in one plugin upload can each state a `version`, `license`, or `description`: the manifest file `plugin.json` and the frontmatter of a `SKILL.md` at the top level. In the Plugins API for Claude Enterprise, `plugin.json` prevails in every such overlap. The skill file contributes only if its frontmatter lists plugin components under a manifest key such as `mcpServers` or `commands`, and even then its `hooks` are left out of the manifest. This behavior is the server's merge of a top-level `SKILL.md` into the manifest.